Where should an agent save its results when tools execute on the developer's own machines? In Claude Managed Agents (beta), the developer decides: they pick a folder under the working directory, state its full path in the agent's system prompt, and gather the files from it themselves. Automatic capture by the Files API depends on `/mnt/session/outputs/`, which is absent in this setup, and the worker uploads nothing on the agent's behalf. The setup in question is the self-hosted sandbox, selected with the environment type `self_hosted`.